**`index` restarts at 0 in each response of a turn**

`index`, the block number in stream events, begins at 0 in every response of a Resumable Messages turn (a Claude Platform beta). A block that paused at index 1 can return at index 0 in the resuming stream:

```json
{"type": "content_block_stop", "index": 1, "incomplete": true}
{"type": "content_block_start", "index": 0, "content_block": {"type": "text", "text": ""}}
```

The client therefore builds the blocks of each response separately. It uses all deltas, including those with `"replayed": true`, which repeat output that the paused response already returned.